# Should `allow_package_managers` be on?

A cloud environment in Claude Managed Agents (beta) with `limited` networking blocks outbound traffic to unapproved hosts. The `allow_package_managers` flag, `false` unless set, adds public package registries and code hosts to those in `allowed_hosts`. Java and PHP name it `allowPackageManagers`, while C# and Go use `AllowPackageManagers`. One question mostly settles the choice: does the environment specify `packages`, the field that installs software before the agent starts work?

**If it does, set the flag to `true`.** The API otherwise rejects the request with a 400 error, and putting the registry hosts in `allowed_hosts` does not avoid that.

**If it does not, leaving the flag `false` lowers risk.** List only the hosts the agent needs.

Turning it on opens the entire set. Besides code hosting and container hosts, Anthropic's list, which Anthropic can change, holds:

| Ecosystem | Hosts |
| --- | --- |
| Ubuntu (apt) | `archive.ubuntu.com`, `security.ubuntu.com`, `ppa.launchpad.net` |
| PHP | `packagist.org`, `repo.packagist.org` |
| Ruby | `rubygems.org`, `index.rubygems.org` |
| Java | `repo1.maven.org`, `repo.maven.apache.org`, `services.gradle.org`, `plugins.gradle.org`, `plugins-artifacts.gradle.org` |
| Go | `proxy.golang.org`, `sum.golang.org` |
| Rust | `crates.io`, `index.crates.io`, `static.crates.io`, `static.rust-lang.org` |
| Python | `pypi.org`, `files.pythonhosted.org` |
| Node.js | `registry.npmjs.org`, `registry.yarnpkg.com`, `nodejs.org` |

**A second question: does the agent handle untrusted input?** Repository files, fetched web content and third-party tool output can all carry a prompt injection, which is text that redirects the agent. If one succeeds, an allowed host could become the route for copying files out of the sandbox. Setting the `bash` tool's permission policy to `always_ask` or `auto` reduces that risk, and it remains available when `packages` forces the flag on.